**We keep our Claude Tag Bundle's repo list in a config file and push it on each deploy. Someone just renamed a repo on GitHub. Anything to worry about?**

Yes. Your file may still hold the former name, and if another repository has since taken that name, sending it can grant Claude access to that other repository. Refresh the stored names from a new read before you update. In Python, with the Claude Tag API (beta, Claude Enterprise organizations only):

```python
client = anthropic.Anthropic()

result = client.beta.organization.claude_tag.bundles.repositories.retrieve(
    "capp_011CZkZjLP1cWxj5EtMmdgbq"
)
```

Bring the names in your file in line with `result.repositories` (write access) and `result.read_only_repositories`, then apply your change and send the update.